Claude's tool use, which connects the model to external tools and APIs, also works with images. Anthropic stated this in its May 30, 2024 release of the feature for the Claude 3 model family, listing it among the features built in for developers. The stated effect was that Claude can incorporate image inputs in live applications.